**When a prompt project outgrows the notebook**

Larger datasets and a rising number of prompts are the signs that a project built on Claude needs evaluation tooling able to scale. Before that point, a Jupyter Notebook serves well as a starting place. In both stages the advice of the Claude Cookbook's July 2024 Retrieval Augmented Generation (RAG) guide is to judge prompts by empirical measurement. For the larger stage it turns to the open source LLM evaluation toolkit Promptfoo.